**Typefaces in Claude Code artifacts**

Google Fonts typefaces can be loaded directly in a Claude Code artifact, the live web page a session publishes to claude.ai (Pro, Max, Ultra, Team, and Enterprise plans). For any other typeface, Claude inlines the font as a `@font-face` data URI. Every typeface also gets a fallback stack, so the page renders even when a font fails to load. To get a particular typeface, name it in your prompt or in your project's design system.